`ant apply`, as used in the self-hosted Docker demo of Anthropic's claude-quickstarts repository, builds resources from two files. The agent comes from `agents/sandbox-demo.md`: its frontmatter holds the configuration and its prose serves as the system prompt. The environment comes from `environments/self-hosted.yaml`. The command displays its plan first and creates both resources only once the user approves.

```sh
ant apply .
```